`disable_parallel_tool_use` and computer use tools were the two tool-related additions to the Claude API in October 2024. The first came on October 3, 2024: setting `disable_parallel_tool_use: true` in the `tool_choice` field turned off parallel tool use and ensured that Claude used at most one tool. The second followed on October 22, 2024, when Anthropic-defined computer use tools were added for use with the new Claude Sonnet 3.5.